The limitation zone of Working Memory covers the situations where an AI model's context window, the fixed-size workspace it can attend to, becomes a constraint. Claude Academy's AI Capabilities and Limitations course places three situations there. The first is very long documents or conversations. The second is a user expecting continuity from one session to another. The third is critical information buried in the middle of long input.